**Q: Funny one: Claude can call our AWS services, but fetching `ip-ranges.amazonaws.com` fails with a message about no region. We allow `*.amazonaws.com`, so shouldn't it be covered?**

Being covered is the problem. `awscli.amazonaws.com`, `ip-ranges.amazonaws.com`, and `checkip.amazonaws.com` are public AWS pages that take no AWS credential, and Claude Tag's Agent Proxy can't sign requests to them. Those requests fail when the federated AWS connection's **Allowed hosts** cover them, as `*.amazonaws.com` does, and the reason text can say that the hostname has no region. Open the connection's **Edit connection** dialog and narrow **Allowed hosts** to the service hosts Claude needs; this takes an organization Owner or an admin with full Claude Tag management permission. If Claude then says that the page's host isn't allowed, add it as an allowed domain.